A product manager named Tomás has been drafting his own long instructions for Claude Cowork, trying to explain how to look through his calendar and team channels and decide what deserves attention first. He keeps rewriting them and wonders whether someone has already built this.

The Productivity plugin for Claude Cowork covers it. It provides skills for inbox sweeps, daily rundowns, meeting prep and decision logs. It ships with two skills, /start and /update, that are already structured to read his calendar and channels and rank what matters. Tomás adds the plugin, runs /start for a start-of-day briefing and runs /update to log the day. Both skills are a starting point that he can customize later. If an admin manages plugins at his company, the plugin may not be available to him yet.